**How do I read, change or get rid of one particular role through the Zoom Accounts API?**

All three actions use the path `/roles/{roleId}`, and the HTTP method picks the action. To get role information, send `GET`; the operation ID is `getRoleInformation`. Updating role information is a `PATCH`, with the operation ID `updateRole`. Deleting the role is a `DELETE`, identified as `deleteRole`.

```
GET    https://api.zoom.us/v2/roles/{roleId}
PATCH  https://api.zoom.us/v2/roles/{roleId}
DELETE https://api.zoom.us/v2/roles/{roleId}
```

The Zoom plugin in Anthropic's knowledge-work-plugins repository lists these under the Roles tag in the Accounts reference of its rest-api skill, and it says to check the Zoom API Hub operation page for the exact scopes before implementing them.